At a software firm that sells to finance teams, Jesús Bailey published a company post that drew good comments. He wants to put money behind it on the professional network, narrow the audience, and stop an older campaign that has run its course.

For LinkedIn Ads, Windsor.ai for Paid Media, a plugin listed in the Claude marketplace, offers a specific set of changes. It can pause or enable campaigns and ads, set budgets, schedules and targeting, and create ads from existing posts. Jesús's plan fits: create an ad from the post he already published, set its targeting and budget, and pause the old campaign. According to the listing, Claude asks the user to confirm each change, and a newly created ad starts paused or as a draft.